The follow-up request in Claude API tool use is a second POST to `/v1/messages` that delivers a tool's output. It includes the same `tools` array as the first call. Its `messages` hold three turns in order: the user's original question, the assistant turn with its text and `tool_use` (tool call) blocks, and a user turn with the `tool_result` block. The body looks like this:

```json
{
  "model": "claude-opus-5-6",
  "max_tokens": 16000,
  "tools": [{
    "name": "get_weather",
    "description": "Get current weather for a location",
    "input_schema": {
      "type": "object",
      "properties": {"location": {"type": "string", "description": "City name"}},
      "required": ["location"]
    }
  }],
  "messages": [
    {"role": "user", "content": "What is the weather in Paris?"},
    {"role": "assistant", "content": [
      {"type": "text", "text": "Let me check the weather."},
      {"type": "tool_use", "id": "toolu_abc123", "name": "get_weather", "input": {"location": "Paris"}}
    ]},
    {"role": "user", "content": [
      {"type": "tool_result", "tool_use_id": "toolu_abc123", "content": "72°F and sunny"}
    ]}
  ]
}
```